**Reading "Error: Unknown or unimplemented member: zoom"**

A `tool_result` containing "Error: Unknown or unimplemented member: zoom" means that a Python implementation of the Claude API's computer use toolset (`computer_toolset_20260801`) got a `zoom` call and had no handler for it. The dispatcher fell through to this line:

```python
raise ValueError(f"Unknown or unimplemented member: {name}")
```

A `try`/`except` around the dispatcher call then stored `f"Error: {err}"` as the content with `is_error` set to `True`, and later actions in that turn were left unexecuted. To withhold `zoom` from an environment that lacks it, set `"configs": {"zoom": {"enabled": false}}` on the toolset entry.